A bulk edit to crypto transactions can produce a result other than the one the user had in mind, and an undo path is there for that case. Both features, bulk edits requested through an AI assistant and a way to reverse them, appear in the Claude marketplace listing for a connector to a crypto tax service. The service and its connector are named Summ.